Go developers building agents on Microsoft Agent Framework for Go (`github.com/microsoft/agent-framework-go`) can bring in Arcjet Guard by wrapping a `functool` or an MCP tool with `GuardTool`. The integration also extends to guarding every tool an agent can see. In the Arcjet plugin for Claude, the skill that handles this work is named `integrate-arcjet-guard-agent-framework-go`.